**Q: Our workflows open pull requests as `github-actions[bot]`. I expected PR Steward to jump on them automatically. Why doesn't it?**

PR Steward, Claude Code's feature for GitHub pull requests, doesn't start by itself on a pull request from `github-actions[bot]`. The comment it posts for this case opens with these words:

```text
PR Steward didn't start: it doesn't start by itself on a pull request from github-actions[bot]
```

You can still use it there with a manual start. Comment `@claude steward` on the pull request, and that starts PR Steward on that pull request. Make it a new top-level comment with the command at the start, posted from an account with write access.